**Q: Before running an evaluation of a Claude classifier, the prep is test cases plus a strong input prompt, right?**

Half right. Developing test cases is the first step. The second is to consult Anthropic's guide to developing test cases, not to build a prompt.

Your version matches a mistake that shows up in the evaluation log of the Claude Cookbook's "Retrieval augmented generation" guide, published July 2, 2024. A generated answer there gave "build a strong input prompt" as the second step, and the judge model, Claude 3.5 Sonnet, marked it incorrect because that is a substantively different step. The reference answer listed these steps to take before a classification evaluation:

1. Develop your test cases.
2. Take a look at Anthropic's guide to developing test cases.